**FSIG Facilitators**

The Financial Services Interest Group (FSIG) in the Model Context Protocol (MCP) community has two people in its leadership, both holding the role of Facilitator for the initial term. They are Sambhav Kothari, who is with Bloomberg and uses the GitHub handle @sambhav, and Peder Holdgaard Pedersen, who is with Saxo Bank and uses the GitHub handle @PederHP.